Which matters more to the project: every Claude feature, or fitting into an existing cloud account? A developer building something new who wants the latest models directly, with billing and support from Anthropic, should pick the first-party Claude API. A developer with an existing cloud commitment, specific compliance requirements, or a wish for consolidated cloud billing and the provider's IAM should pick a cloud platform API on AWS, Google Cloud, or Microsoft Azure, after checking that the needed features are available on that platform.